**Worked example: one bill coded quietly, one sent to the owner**

The coding rules of the ap-processor skill, in Anthropic's small-business plugin, include two made-up bills for an owner named Ray.

**Ferguson invoice 88231, USD 3,417.02, four lines**

- Lines 1–2, condenser and line set, USD 2,980: the job reference "Maple St" is printed on the line, so these go to Materials, job Maple St.
- Line 3, shop consumables, USD 196: with no job reference, it goes to Shop Supplies, overhead.
- Line 4, freight, USD 241.02: allocated to Maple St with the materials it carried.

No question is raised, because vendor history and the printed line references agreed. Vendor history ranks first in the skill's order of evidence, ahead of the purchase order, the line detail, the owner's stated rule and, last, asking. Claude is told to use the strongest available signal and stop. Line-by-line coding also matches the rule for supply-house invoices covering several jobs, which the rules call the most common source of bad margin data: split by line when lines carry job references, or by the owner's allocation when given, recording it for next time.

**First bill from a new sheet-metal fabricator, USD 8,900**

Its single line reads "fabrication per quote." Automatic coding requires vendor history that agrees across at least three prior bills, with nothing on the current bill contradicting it, and this vendor has none. Bills that miss the threshold go on the "needs your call" list with a proposed code and one line of reasoning. This one reaches Ray with a proposed code of Subcontractor and a note that it is a new vendor with no history and an amount large enough to matter.